A marine biology lab on the discounted Scientists Claude Team plan wants a tool that turns dive notes into structured species counts through the Claude API. The graduate student building it adds up the lab's eight Standard seats and four Premium seats and budgets $560 USD a month.

His per-seat rates are right. A Claude Team plan includes $20 USD of monthly API credit per Standard seat and $100 USD per Premium seat, and the discounted Team plans (Nonprofit, Scientists) are eligible at those same rates. His total is wrong, because the credits for all seats are pooled into one monthly balance capped at $500 USD. The lab receives $500 USD, and more seats would not raise it.

The pool is not divided among seat holders. It arrives as a single balance in the Claude Console organization linked to the plan, where the species-count tool makes its requests.